**Claude clearly read a document, but my hook found no text in any `attachment` block. How did the content get past me?**

It likely arrived in a different block type. In Inference hooks, available to Claude Enterprise organizations only, document text can reach your AI security server in an `attachment`, `text`, or `tool_result` block. When Claude gets only an attachment's file path, the transcript holds just the text that tools return from the file, and nothing else from it.

This Python helper reads all three:

```python
def block_text(block):
    if block["type"] in ("text", "attachment"):
        return block.get("text") or ""
    if block["type"] == "tool_result":
        return block["content"]
    return ""
```

The `or ""` covers attachments, whose `text` can be `null`.